**I just subscribed to Claude Pro and I'm new to all this. How do I actually make one of those Home Screen widgets?**

There are two steps. First, update the Claude mobile app. Second, open a chat in the app and ask Claude to make a widget for your Home Screen. Your Pro plan qualifies, since the feature, announced on December 14, 2026, is in beta for Pro, Max, and Ultra plans. Check your device as well: the Claude app supports these widgets on iPhone and iPad running iOS 26.4 and later, and on Android 12 and later.